**Can I find-and-replace `cma-onprem` in my `volumes:` lines?**

*Upgrading self-hosted Claude Managed Agents from 0.15.0 on Docker Compose. Container paths go from `/etc/cma-onprem/` to `/etc/cma-server/`, so I assume a global replace across my own mounts is safe.*

It isn't safe. A `volumes:` line has the host path before the first colon and the container path after it, and only the container path gets the new name. If the replace also renames the host path, Docker mounts an empty directory. For a host directory that happens to carry the old name, the edit looks like this:

```yaml
volumes:
  # before: - /etc/cma-onprem/:/etc/cma-onprem/
  - /etc/cma-onprem/:/etc/cma-server/
```

The same rule covers `/run/cma-onprem/` to `/run/cma-server/`, and it applies to upgrades from 0.15.0 or earlier where you added your own Compose files or mounts.